**Will my response-parsing tests break if I move from a plain call to an accumulated stream?**

*We have fixtures built around what `client.Messages.New()` returns in Go. Sister teams use C#, Java, Rust and PHP.*

The parsing code receives the same kind of object. Each Anthropic SDK has an accumulation helper that gathers the events of a Messages API stream into a complete `Message`, and that `Message` is identical to what the non-streaming call returns. The non-streaming call it matches is `client.Messages.New()` in Go, `client.Messages.Create()` in C#, `client.messages().create()` in both Java and Rust, and `$client->messages->create()` in PHP. In Python the match is `client.messages.create()`. For your Go service, the streaming call is `.NewStreaming()` and the helper is `message.Accumulate()`.